**Sideloaded entries versus the centrally deployed cache: a comparison for Claude for Office admins**

The debug command in Anthropic's claude-for-msft-365-install plugin separates two places where an old Office add-in manifest can linger. A sideloaded manifest is one installed locally for testing; a centrally deployed one comes through M365 Admin Center.

| | Sideloaded manifest | Centrally deployed, Windows |
|---|---|---|
| Location | macOS: `<addin-id>.manifest-*.xml` in each app's `Documents/wef`. Windows: a registry value under `HKCU:\SOFTWARE\Microsoft\Office\16.0\Wef\Developer`, with no per-add-in file | `%LOCALAPPDATA%\Microsoft\Office\16.0\Wef\<guid>\…` |
| Identified by | Add-in ID | Opaque hashes |
| Removal | By ID, which the debug command calls safe | Prefer waiting out the service TTL or redeploying with a fresh `<Id>` |
| Touched by the plugin's `clear-addin-cache` scripts | Yes | No, deliberately |

Microsoft warns that "deleting individual manifest files can cause all add-ins to stop loading." According to the debug command, that warning concerns the centrally deployed cache and not the sideloaded entries.

The two also differ in risk to user data. The WebView stores chat history, skills, MCP registrations and memory keyed by the origin the add-in is served from, not by add-in ID. Clearing a sideloaded manifest with the scripts therefore cannot reach it: on macOS the data sits in `Data/Library/WebKit/WebsiteData`, a different subtree from `Data/Documents/wef`, and on Windows the script writes only to `HKCU` and never to disk.

Wiping the Windows `Wef` folder is another matter. That same user data lives inside the tree, under `%LOCALAPPDATA%\Microsoft\Office\16.0\Wef\webview2\…`, so the wipe deletes conversations along with the manifest cache, and Anthropic cannot restore them. Anyone about to delete the folder should run the plugin's `:export-data` command first.